A team building an on-call assistant for a payments backend tests it with prompts such as "Fix the crash; the stack trace points to `ledger.py`." Their Claude API agent passes nearly every case, yet it flounders when an engineer types only "refunds are failing."

The fault lies in how the eval (the scored set of test cases) is written. Anthropic's eval health checklist for apps built on Claude says that agentic cases, where an agent diagnoses or fixes something, should supply the symptom and leave out the investigation. A prompt that already contains the log line, the failing test name or the file measures whether the model can read a hint. It does not show whether the model can find one.

The team should rewrite each prompt as what a user would plausibly report, such as "refunds are failing," and let the agent fetch the logs, tests and files itself.